**Discussions of pay and working conditions in Claude smart reports**

An admin can't ask a smart report to look for coworkers discussing pay or working conditions. Collective bargaining and organizing are equally closed to custom questions, and a session in which Claude detects these subjects counts only in aggregate, without a summary. Smart reports, which Claude Enterprise organizations use to see how teams work with Claude, place all three subjects under the restricted topic named union activity, where the always-on privacy guardrails apply.